**`claude -p "query"`**

The shell command `claude -p "query"` runs one Claude Code query and then exits. The text in quotes is the question or instruction, and the command is run from the terminal.

```bash
claude -p "explain this function"
```

It differs from `claude` and `claude "task"`, both of which start Claude Code's interactive mode. With `-p`, the query is a one-off.